A developer runs a recipe-scaling assistant on the Claude API and wants to know whether a rewritten system prompt helped. She has a spreadsheet of twenty tricky recipes and a Python function that scores ingredient quantities, and she assumes both must be thrown out to measure things properly.

The `/claude-api build-eval` workflow for Claude-powered apps keeps them. An eval is three things: a set of input examples, a way to run the app against each input, and a way to grade each output. The workflow asks which pieces already exist, counting even an informal spreadsheet as test cases, and builds only what is missing. Her scoring function is a grader, so it gets wrapped and is not rewritten. Her spreadsheet supplies cases, subject to an audit. The missing piece is the harness, the script that runs the app over the inputs. The reused and added pieces are stated before any code is written.